Readers of a gardening advice site get answers about pest outbreaks, and the editor wants to see what the assistant looked up for each one. The developer considers asking Claude to describe its research at the end of every reply.

The record is already in the response. When the Claude API runs a server tool such as `web_search` or `web_fetch`, the response contains `server_tool_use` blocks showing what ran and what came back. The site can read those blocks and display them to the editor.

In a turn that calls only server tools, Anthropic's server-side loop has run the operation and fed the output to the model before the response arrives, so the blocks describe finished work. The exception is a loop that stops before completing, most often because it paused. A paused response comes back with `stop_reason: "pause_turn"`.